A remote host whose glibc predates 2.17 can keep Claude Code from running in a Claude Desktop SSH remote session. Running `ldd --version` on the host checks for this. An old glibc is only one possible cause of the error, which carries the code `[CLI_NOT_RUNNABLE]` and the text `Claude Code didn't run on <host>`. Switching to a host with a supported operating system and processor is the answer to a different message, `Unsupported remote platform`.